**Q: For compaction I make a second Claude API call and drop the tool definitions, since a summarizer doesn't need them. That's cheaper, right?**

You send fewer tokens, but you lose the cache. Prompt caching matches an exact prefix rendered as `tools`, then `system`, then `messages`, so a call without the parent's tools differs from the first byte and misses the parent's cache entirely. The same holds for any fork (summarization, compaction, a sub-agent) that rebuilds `system`, `tools` or `model` with even a small difference. Copy all three verbatim and add the fork's instruction last. In Python:

```python
fork = {
    "model": parent["model"],
    "tools": parent["tools"],
    "system": parent["system"],
    "messages": parent["messages"] + [
        {"role": "user", "content": "Condense the conversation so far."}
    ],
}
```